To prototype a market research assistant quickly, a developer lets Claude control the mouse on a personal laptop, with an administrator account, saved passwords, and open access to the web.

This setup ignores the recommended precautions for the computer use tool. Computer use has risks distinct from standard Claude API features, and they grow when the internet is involved. Three changes address the laptop's problems. First, move the desktop into a dedicated virtual machine or container with minimal privileges, which guards against direct system attacks and accidents. Second, keep sensitive data such as account login information out of the model's reach, to prevent information theft. Third, restrict internet access to an allowlist of domains, so less malicious content is encountered. Because the application executes every `computer_toolset_20260801` call, the developer controls the environment where these limits are set.